A request that sets custom sampling values and a particular tool selection mode needs review when a fixed thinking budget is added on the Claude API. While thinking is on, `top_k`, `top_p`, and `temperature` are limited. For tools, the usual rules for thinking with tool use hold, and `tool_choice` must be `none` or `auto`. These restrictions come with extended thinking, the deprecated setting selected by thinking type `"enabled"` and `budget_tokens`.